**Design note: a debugging routine for Claude Tag API integrations**

Our integration manages Bundles through the Claude Tag API, a beta that is open only to Claude Enterprise organizations. This note sets out how operators investigate configuration problems, with domain entries (Bundle rules that allow or block hosts) as the running case.

*Establish the current state.* An operator begins by reading what applies in the affected channel. That API read lists every setting and its origin.

*Establish the history.* To learn what a change did, the operator consults the Claude Tag Activity Feed events, which reveal the settings that a change touched.

*Route known error codes to a fix.* Two `400` codes on domain entry requests get specific runbook text:

- `domain_limit_exceeded` ("the bundle holds as many Bundle Domains as it can"): the Bundle can take no more entries. The operator deletes one, or adds the host to an existing entry whose action, ports, methods, and paths are the desired ones.
- `credential_host_restricted`, with a message starting `match.hosts:`: the request would allow a host that the organization blocks through an entry beyond the API's reach, for example a read-only entry or one in a Bundle the API can't change. The operator drops the host or edits the block entry in claude.ai, and turns to the Anthropic account team if claude.ai doesn't show it.

*Prepare for escalation.* The integration stores the `request_id` found in each error response body, because a message to support should quote it.